**String or blocks: what goes in `content` for an in-array system message?**

*My serializer emits block arrays for every message. Will a system entry inside `messages` need special handling?*

It won't. In the Claude Messages API, `content` on a mid-conversation `role: "system"` message accepts what `user` and `assistant` turns accept: a plain string or content blocks. Both of these forms are allowed:

```json
{ "role": "system", "content": "Write all SQL as parameterized queries." }
```

```json
{
  "role": "system",
  "content": [{ "type": "text", "text": "Write all SQL as parameterized queries." }]
}
```

The instruction applies from the message's position in the conversation onward. Placement does need care. A system message with content must directly follow a `user` turn (or an `assistant` turn ending in a server tool result), and then either end the array or precede an `assistant` turn.